**Rolling out the Claude Office add-ins on your own cloud provider or gateway**

An IT admin who wants Claude in Microsoft 365 apps without individual Claude accounts has three jobs: set up cloud resources when connecting directly to Amazon Bedrock or Google Cloud Vertex AI, produce the add-in manifest, and get admin consent. One guided flow covers all three for an organization-wide Claude for M365 deployment, and it also serves organizations on Microsoft Foundry or an LLM gateway. The tool that provides this flow is the `claude-for-msft-365-install` plugin.